The options inside **Policy for new workspaces** cover review, storage and encryption for an organization using the Enterprise Frontier Safeguards beta on Claude Platform. Under **Who reviews flagged cases?** you can require Anthropic Human Review to be on or off. You can require customer-owned storage, meaning your own bucket, or a customer-managed key, meaning an encryption key from your own key management service. You can also name a specific bucket or key. Add the bucket or register the key before requiring it.